Jun inherited a warehouse label-writing service in which Claude API requests are built in several modules. He needs each wholesaler's traffic to be distinguishable to Anthropic and would rather not trace every module by hand.

The feature is user profiles, one per end customer, and the Claude API skill bundled with Claude Code has a subcommand that adds them. Jun first confirms that he has the organization for end-customer traffic and the credentials to create user profiles and send their IDs. He runs `claude update`, opens Claude Code in the repository that builds the requests, and enters:

```text
/claude-api user-profiles
```

The subcommand edits code after he approves its plan, and it asks before sending API requests to test the changes. An engineer should review the new code. That code sends no IDs until Jun turns on the setting named in the subcommand's final report.